**Q: I want my Claude in Chrome calendar review to run on a timer. I figure it runs in the cloud, so I can shut my laptop down, right?**

It needs your machine. A scheduled Claude in Chrome workflow works only while your computer is awake, with both Claude Desktop and Chrome open. To set it up, open Claude Desktop and create a scheduled task. Use your calendar-review prompt as the task, and add a line asking Claude to use Claude in Chrome, the extension that lets it work with web pages. Set the task to require your computer. If the laptop is off or asleep at the scheduled time, or either app is closed, the workflow won't work.